# Questions and Answers on Skill Descriptions and Trigger Testing

**My `SKILL.md` body explains when the skill applies. Is that enough?**

It is not. With Agent Skills, an agent sees only each skill's `name` and `description` at startup, so the description bears the full burden of triggering. When the description leaves out the situations where the skill is useful, the agent has no way to know that it should reach for the skill.

**Should the description explain how the skill works internally?**

User intent should be the focus instead. The agent matches descriptions against what the user requested, so the text should describe what that person is trying to accomplish. For a CSV analysis skill, getting a chart from a data file is a user goal, while the way the skill parses rows is an implementation detail.

**How can I tell whether my wording works?**

Write eval queries, which are realistic prompts labeled according to whether they should trigger the skill. Around 20 is the recommended number, split into 8-10 that should trigger and 8-10 that shouldn't.

**Every should-trigger query loads my skill. Does that show that the description is good?**

The answer depends on how hard those queries were. A prompt that asks for precisely what the skill does would trigger under any reasonable description, so success on it says little. The most informative should-trigger queries are those where the skill would help even though the prompt does not make the connection obvious. "My boss wants a chart from this data file" never mentions CSV, which makes it a case where the description's wording determines whether a CSV analysis skill loads.